**Q: I'm attaching a document to the first message that my deployment sends, and I'd love to give it a name and a little background so the model knows what it's looking at. Does Anthropic's Terraform provider have fields for that?**

It does. Within a `user_message` initial event of the `anthropic_beta_deployment` resource, a `document` content block has three optional attributes. The `source` attribute gives the source of the document data, `title` is a string with the document's title, and `context` is a string with additional context about the document for the model.

```terraform
document = {
  title   = "Report notes"
  context = "Notes on how the daily order report is laid out."
  source  = { text = { data = "List the orders by time." } }
}
```